Which searches bring people to a plugin, how often its listing gets viewed, and how many installs it has on each product surface and version are questions a developer can answer after the plugin goes live. The answers come from the usage analytics that Anthropic announced with its new submission portal, where developers on paid Claude plans submit plugins to the Claude directory.